**Q: I'm calling `/threads/{thread_id}/events/stream` for a Managed Agents subagent and getting a 404. Wrong thread ID?**

The path is the problem here. In Claude Managed Agents, the thread stream path is `/threads/{thread_id}/stream`, with no `events` segment. The full request is:

```
GET /v1/sessions/{session_id}/threads/{thread_id}/stream
```

A 404 on the thread stream URL means one of two things: a wrong path, or a missing managed-agents beta header. The thread endpoints are beta-gated, so if the corrected path still returns 404, confirm that you are sending `managed-agents-2026-04-01`.

The Python SDK method name does include `events` even though the URL doesn't:

```python
client.beta.sessions.threads.events.stream(
    thread_id,
    session_id=session.id,
    betas=["managed-agents-2026-04-01"],
)
```

The thread ID arrives as `session_thread_id` on the `session.thread_created` event.